To cope with near-miss tool names, the developer of a property-management assistant restarts the whole conversation whenever Claude Sonnet 5.5 asks for `createworkorder` in place of the declared `CreateWorkOrder`. Tenants lose their progress each time.

The harness, the code that runs tool calls for the model, has two better options:

* **Accept the call.** When the match is unambiguous, run the tool even though the letter case is wrong. If only one declared tool matches `createworkorder`, run `CreateWorkOrder`.
* **Return an error result.** Send a `tool_result` with `is_error: true` that states the exact expected name, for example "Unknown tool. The expected name is CreateWorkOrder." Claude Sonnet 5.5 usually corrects the call on its next turn.

Both options also apply when Claude Sonnet 5.5 passes a known parameter under a slightly different name. Either way, the conversation continues.